Archiving an agent, environment or memory store in Claude Managed Agents affects new and existing sessions differently. A new session cannot reference the archived resource at all. A session that already exists continues running. Memory stores add one catch for those existing sessions: their writes do not reach a store that has been archived. Since archiving is permanent and has no unarchive, these effects last.